**What makes the server shut down a script in Claude Managed Agents, and what happens to the tool calls it had in flight?**

With async tools (beta), ending a script closes all of its open calls, including any that wait on you for an answer. Cases in which the server ends a script include these:

- You interrupt the agent.
- The agent itself ends the script.
- The script can't be resumed by the server.
- The open scripts of the thread go past their memory limit.
- The session reaches its budget, and one of the rules at the cap ends the script.
- An error ends the scripts, or a stop other than the budget fails the thread of a workflow run.

These are examples, so don't treat the list as complete.